**Troubleshooting: weak answers from Claude on long documents**

*Symptom:* A prompt with large documents or data-rich inputs, 20k tokens or more, gets answers that are unfocused or that draw on irrelevant passages.

*Check 1: Where is the question?* If the query, instructions, and examples come first and the documents trail behind, reverse the order. Long material belongs near the top of the prompt, above all three. This arrangement improves performance across all Claude models. In tests, ending the prompt with the query lifted response quality by as much as 30 percent, most of all for complex inputs with several documents.

*Check 2: Are the documents marked off from each other?* Give each its own `<document>` tag. Inside it, put the text in `<document_content>`, and the origin in `<source>`, along with subtags for any other metadata.

*Check 3: Does Claude go straight to the answer?* Ask it to pull out relevant quotations before doing the task. Quoting first helps current Claude models (Claude 4.6 and later, and Claude Haiku 4.5) concentrate on what matters and disregard the remainder.

A prompt with all three fixes, where the double-brace names stand for document text:

```xml
<documents>
  <document index="1">
    <source>annual_report_2023.pdf</source>
    <document_content>
      {{ANNUAL_REPORT}}
    </document_content>
  </document>
  <document index="2">
    <source>competitor_analysis_q2.xlsx</source>
    <document_content>
      {{COMPETITOR_ANALYSIS}}
    </document_content>
  </document>
</documents>

Find quotes relevant to our strategic advantages and place them in <quotes> tags. Then, based on these quotes, list recommended Q3 focus areas in <info> tags.
```